**Say I detach a Bundle from a Slack channel and attach it again next week through Terraform. I assume the Bundle Target gets a brand-new ID?**

It does not. For the `anthropic_beta_claude_tag_bundle_target` resource in the Anthropic Terraform provider, the same Bundle and the same target always give the same `id`, and that holds after a detach followed by a new attach. Re-attaching that Bundle to that channel brings back the `btgt_` identifier you saw before.

The identifier is also unique: no two Bundle Targets, meaning attachments of one Bundle to one Slack channel or workspace, have the same `id`. A different Bundle on the same channel, or the same Bundle on a different channel, has a different one. The value itself is opaque.